**Organization controls in Claude Code, by authentication method**

Claude Code's organization-level controls and usage visibility depend on how a session authenticates. There are seven routes: a Claude subscription (a claude.ai sign-in), the Anthropic Console, and five cloud providers, which are Amazon Bedrock, Claude Platform on AWS, Google Cloud (Anthropic managed), Google Cloud (Google managed), and Microsoft Foundry.

*Analytics.* Subscribers get the analytics dashboard on Team and Enterprise plans, while the analytics API is limited to Enterprise. The Anthropic Console offers the dashboard and the API only, because contribution metrics need a claude.ai Team or Enterprise organization. None of the five cloud providers has the dashboard or the API.

*Server-managed settings.* These come with Team and Enterprise subscriptions and are missing on all five cloud providers.

*Zero Data Retention.* The terms differ by route:

- Claude subscription: qualified Enterprise accounts.
- Anthropic Console and Claude Platform on AWS: qualified accounts.
- Google Cloud (Anthropic managed): on request, through your Anthropic account representative.
- Amazon Bedrock, Google Cloud (Google managed), and Microsoft Foundry: subject to your agreement with AWS, Google Cloud, or Azure respectively.

*Traffic to Anthropic.* Error reporting and telemetry to Anthropic are off by default on four providers: Amazon Bedrock, Google Cloud (Google managed), Microsoft Foundry, and Claude Platform on AWS. That default does not stop everything. Some traffic still reaches Anthropic, and there is a way to opt out of it.